Staying in a discussion while creating issues, organizing projects, and updating plans is possible in Linear, according to the product's Claude Marketplace listing. Linear is a product development system for engineering, product, and design teams, and the listing groups these three actions under the heading "Turn conversations into work."